Attaching a role or swapping members is outside what a Claude Enterprise group update can do. Membership has its own add and remove endpoints, and the update request edits only the group's `name`. It fails with 400 on a `scim` group, which the identity provider owns. For a directly created group, an Enterprise Admin API key with `write:rbac_groups` renames it through `POST /v1/organizations/rbac_groups/{rbac_group_id}`, or through `client.beta.organization.rbac_groups.update` in the Anthropic Python SDK:

```python
client = anthropic.Anthropic()

renamed = client.beta.organization.rbac_groups.update(
    "rbac_group_01UvWxYzAbCdEfGhIjKlMn", name="Platform Engineering"
)
print(renamed.name)
```